**Nested folders for uploads: create them first? And what if I skip the path?**

*Managed Agents session, several attached files. I'd like them in subfolders, but nothing has run yet to make directories.*

You don't need to prepare anything, because parent directories are created automatically. In Claude Managed Agents, `mount_path` on a file resource is optional. When you set it, make it absolute and remember that it sits under `/mnt/session/uploads/`. When you omit it, the file's ID becomes its name: `/mnt/session/uploads/<file_id>`.

```ts
resources: [
  { type: "file", file_id: a.id, mount_path: "/q3/sales.csv" },
  { type: "file", file_id: b.id },
]
```

With `a` and `b` as uploaded Files API files, the first appears at `/mnt/session/uploads/q3/sales.csv`. The second appears directly in `/mnt/session/uploads/`, named after `b.id`.